**Q: An enforcement action on a customer's user profile has the next step `verify`. I take that to mean the user can get it lifted by proving who they are. Is that so?**

Yes. In the beta User Profiles API, `verify` means that the end user can clear the action by passing an identity check. The value belongs to `BetaUserProfileEnforcementActionNextStep`, which gives the next step on an enforcement action, meaning an unresolved limit that Anthropic has placed on the entity a profile represents.

```
BetaUserProfileEnforcementActionNextStep = "verify"
```

Although `verify` is the one value documented, more values may be added. Code that encounters a value it does not recognize should read it as `null`.